An alert in a retail budgeting app fires whenever a field in Claude's reply comes back blank, and it has been firing on answers that look perfectly fine. The on-call developer pulls up one Messages API response from Claude Opus 5.6, requested with `thinking={"type": "adaptive"}` in the Python SDK:

```json
{
  "content": [
    {
      "type": "thinking",
      "thinking": "",
      "signature": "EosnCkYICxIMMb3LzNrMu..."
    },
    {
      "type": "text",
      "text": "**Apply the 25% discount first, then the $15 coupon.** You'll pay **$81.00**. ..."
    }
  ]
}
```

Nothing failed. Thinking is Claude's working-out before it answers, and its text is hidden by default, so the block carries an empty `thinking` string alongside a `signature`, the encrypted copy of the full thinking. The answer follows in the `text` block. The alert should treat this shape as normal. If the team wants readable text there, adding `"display": "summarized"` to `thinking` returns a summary at the same cost.